**Build-up walkthrough: growing an agent in five stages**

Starting from the smallest valid definition shows what each field of a Claude Managed Agents (beta) agent adds. An agent is the reusable configuration behind a session.

*Stage 1: identity and model.* `name` and `model` are the only required fields. The model can be a plain ID, or an object when settings travel with it:

```json
{"id": "claude-opus-5-6", "speed": "standard", "effort": "high", "inference_geo": "global"}
```

*Stage 2: persona.* The `system` field holds the system prompt, which sets behavior and persona. Ruby spells the field `system_`, while C# and Go use `System`. Job instructions stay out of it, since user messages describe the work to be done.

*Stage 3: built-in abilities.* One entry in `tools` grants the pre-built toolset for writing code, reading files, searching the web and more:

```json
{"type": "agent_toolset_20260401"}
```

With no permission policy configured, the toolset uses its default, `always_allow`.

*Stage 4: outside capabilities.* The same `tools` list can also carry MCP tools and custom tools next to the pre-built ones. MCP servers, which provide standardized third-party capabilities, are listed in a field of their own, `mcp_servers`. Its name varies by SDK: `mcpServers` in Java and PHP, `McpServers` in C#, and `MCPServers` in Go.

*Stage 5: delegation.* Setting `multiagent` lets the agent pass work to other agents, either as subagents or in dynamic workflows, and optionally consult an advisor model. Choosing the `multiagent_20261001` type turns dynamic workflows on, so an agent that should not use them needs them disabled explicitly.